Retrieving records from an advisory firm's CRM inside Claude is handled by tools named for the record they fetch. Opportunities have `GetOpportunity`, `GetOpportunityPipeline` and `GetOpportunityStage`, while firm-specific data has `GetCustomObject`, `GetCustomObjectType` and `GetCustomFieldValue`. Rounding out the group are `GetContact`, `GetNote`, `GetEvent`, `GetMeeting`, `GetProject` and `GetRepeatingTask`. These tools belong to the Wealthbox connector, which the Claude marketplace lists for the Wealthbox CRM.